A 400 error can appear when Go code tries to download every file listed for a Claude Managed Agents session (beta). Being in the listing does not guarantee that a file can be downloaded: some entries cannot, and requesting them returns that 400. The remedy is to skip those entries before calling `client.Files.Download`. In the Anthropic Go SDK, the flag that identifies them is the file's `Downloadable` field, false for files to skip:

```go
// inside the loop over the session's files
if !f.Downloadable { continue }
resp, err := client.Files.Download(ctx, f.ID, anthropic.FileDownloadParams{})
```